On Claude Platform on AWS, a faulty key policy surfaces as an error on the request that attaches a customer-managed encryption key (CMEK) to a Workspace, because validation against the Workspace runs at that moment. An organization's own key has to be single-Region and share the Workspace's Region. When it lives in a different AWS account from the Workspace, updating an active Workspace is the only way to attach it. The ARN of the AWS KMS key is what `external_key_id` holds, an attribute that the Anthropic Terraform provider's `anthropic_beta_workspaces` data source reads.